**Finding documents removed from a Claude project**

Deleting a document from a Claude project creates an entry in the activities that the Claude Compliance API lists at `GET /v1/compliance/activities`. The entry says which document was removed through `claude_project_document_id` and which project held it through `claude_project_id`. Its `type` is `claude_project_document_deleted`, and filtering on that value returns these deletions:

```
GET /v1/compliance/activities?activity_types[]=claude_project_document_deleted
```